**`thread_not_found` handler for late results in the Python SDK**

`thread_not_found` arrives as a 404 when the Claude Messages API can't continue a message thread (beta). With async tools, each continue request carrying a late result, an async call's delayed outcome, can hit it, including on a thread used moments earlier. Wrap every such request and replay on this code.

```python
def error_code(e: anthropic.APIStatusError) -> object:
    body = e.body if isinstance(e.body, dict) else {}
    return ((body.get("error") or {}).get("details") or {}).get("error_code")

try:
    reply = client.beta.messages.create(
        model="claude-opus-5-6", max_tokens=16000,
        messages=new_messages,  # late result first
        thread={"type": "continue", "previous_message_id": previous_id},
        betas=["message-threads-2026-08-12"],
    )
except anthropic.APIStatusError as e:
    if error_code(e) != "thread_not_found":
        raise
    reply = None  # replay the full conversation in a new create request
```